**Similar-looking Claude messages about guests and workspaces in Slack**

An admin may get reports of Claude posting messages in Slack such as "Claude doesn't respond in channels that include guests" or "Couldn't check this channel just now." Wording matters here, because the cause and remedy differ from one message to the next, and not all are refusals: one is only a notice, after which Claude still answers. Identifying the precise text comes before any change. These messages come from the checks for guests and for cross-workspace sharing that Claude Tag runs ahead of replying in a channel.